# Cheat sheet: computer toolset calls, turns and cache breakpoints

This sheet applies to `computer_toolset_20260801` on the Claude API. A *member* is one action of the toolset, and a *batch* is several member calls returned in a single turn.

## Shape of a call

Each call arrives as a `tool_use` block. The member goes in `name`, the toolset in `toolset_name`, and `input` holds only that member's parameters. This block presses Tab four times:

```json
{
  "type": "tool_use",
  "id": "toolu_01Sb4g7TkY9wLu3pX6zM8eQc",
  "name": "key",
  "toolset_name": "computer",
  "input": { "text": "Tab", "repeat": 4 }
}
```

## Inputs worth memorizing

| Member | Example `input` | Meaning |
| --- | --- | --- |
| `scroll` | `{"coordinate": [500, 400], "scroll_direction": "down", "scroll_amount": 3}` | Turn the wheel three clicks downward at that point. |
| `zoom` | `{"region": [100, 200, 400, 350]}` | Inspect that rectangle at full resolution. |
| `cursor_position` | `{}` | Report the cursor location as brief text in screenshot pixels, like `X=512, Y=384`. |

## How many calls per turn

- Expect several blocks in a turn unless you say otherwise.
- If your loop can run only one action for each round trip, set `disable_parallel_tool_use` to `true` inside `tool_choice`. Claude then returns no more than one member `tool_use` block per turn.

## Where prompt caching breakpoints land

- In the tool definition, `cache_control` is entry only. It belongs on the `computer_toolset_20260801` entry itself.
- In the conversation, a breakpoint may sit on a `tool_use` or `tool_result` block. When that block belongs to a batch, the breakpoint takes effect where the batch ends, whichever block carries it.